Same-day answers to cross-asset questions are the result for traders, while faster incident diagnosis is the result for engineers. The second follows from agents collecting evidence out of logs, tick data and configuration and ranking likely causes whenever fills or latencies look wrong. Anthropic claims these outcomes for Claude in front-office trading and execution in its guide "The AI Investment Firm".